**The `/claude-code/session-id` parameter never shows up in SSM for my long-horizon coding agent demo. I assume the agent itself can still run without it?**

That is correct, though you lose something else. LEARNINGS.md in `anthropics/riv2025-long-horizon-coding-agent-demo` explains that the CDK-generated policies included no `ssm:PutParameter` permission. Without it, `store_session_state_ssm()` in `bedrock_entrypoint.py` silently failed, and neither `/claude-code/session-id` nor `/claude-code/current-issue` was ever written.

The document states that this does not break the agent. What it eliminates is the health-check signal that the issue-poller uses to detect stale sessions. An inline IAM policy that grants SSM access to the `/claude-code/` parameters is the documented fix.